A clinical operations director at a sponsor company reads that one of his investigators holds a patent on the device being tested. He wonders whether removing her is the only option.

It is one of four in the conflict management guidance of Anthropic's clinical-trial-protocol skill (anthropics/healthcare repository). The sponsor reviews the financial disclosures, and if it identifies a potential conflict of interest, it assesses whether that conflict could affect data integrity. The mitigation strategies listed are increased monitoring, independent data verification, excluding the investigator from the study, and disclosing the conflict to the institutional review board (IRB) and in publications.

The director would begin with the data integrity assessment and then consider these measures. The IRB also has a say, since it may review and approve or may require additional mitigation.